An agent whose tool has just refused an action may need to tell the user why. To make that possible, a skill can describe a hard limit even after enforcement of that limit has moved from the subagent's prompt into a tool. The tool enforces the rule and the skill supplies the explanation. This arrangement is part of the fold step in Anthropic's single-agent-loop-kit.